**Making an eval budget open to inspection**

Someone approving spend on a Claude eval can check the assumptions only if the math is shown. The estimate therefore spells out its factors and gives a low-high range along with the total. The approved case and repetition counts are what gets run; altering either means redoing the estimate. Once the run finishes, the measured cost is written over the projected one. The calculation on display, with `$C` as the pilot run's per-case cost, is:

```
N cases × R reps × $C
```